**Why a multi-step Claude agent feels slow**

Each trip an agent makes to the Claude API starts with a wait before the first token arrives, and tools run in the gaps between trips. Five model calls for one answer mean that initial wait is paid five times, with tool time added on top. Latency therefore scales with the number of calls multiplied by time to first token (TTFT). Cutting round trips and running the necessary ones in parallel are the fixes that the Claude Cookbook groups under the name agent loop efficiency.